Claude Enterprise handles three MCP tunnel tasks through steps of its own: tracking expiry dates, responding to a compromised MCP tunnel, and removing an MCP tunnel. The breach-response and teardown procedures described for MCP tunnels on Claude Platform, a research preview feature, are a separate set. An organization whose tunnel belongs to Claude Enterprise follows the Claude Enterprise steps for those tasks.